The variables to deploy for Claude Desktop local sessions (v1.44121.0 or later) depend on what you want to alter about the proxy that Desktop passes along. If a different proxy address is the goal, three variables go into Claude Code's managed settings as a group: `HTTPS_PROXY`, `HTTP_PROXY`, and `NO_PROXY`. If the existing proxy is fine and only certain hosts should skip it, deploy just `NO_PROXY`.